**Website SEO Audit plugin: does it connect to api.pagespool.com?**

Yes. The Claude marketplace listing for Website SEO Audit, a plugin made by Pagespool, has a "What's included" list, and one of its two items is named "Pagespool for SiteOne Crawler". The listing states that this item connects to `api.pagespool.com`. The other included item is `website-seo-audit`, which produces an SEO (search engine optimization) audit of a website with new titles and meta descriptions to paste in. Of the two entries, "Pagespool for SiteOne Crawler" is the one that carries the connection note.